Learners who want to check their understanding as they study Claude on Vertex AI get a quiz after every topic, eight in all, plus one more as a final assessment. That makes nine quizzes, and a completion badge appears as the last item in the outline. This is how Claude Academy structures its course titled "Claude on Google Cloud".